**Q: I live in the shell. Which version of Claude Code should I get, and which install method needs the least upkeep?**

Get the Claude Code terminal CLI, the full-featured command-line version. It lets you edit files, run commands, and manage your entire project without leaving the command line.

Use the native install, which is the recommended method. You run one install command for your system (there are separate commands for macOS/Linux/WSL, Windows PowerShell, and Windows CMD). Native installations update automatically in the background, keeping you on the latest version with no manual step. Homebrew and WinGet can install Claude Code too, but those installations do not auto-update, so you would have to run their upgrade commands yourself.